**What effort do I get if I set nothing?**

*Switching from Claude Opus 5 to Claude Opus 5.5. I've never touched any effort setting. Same default?*

The defaults differ. Claude Opus 5 defaults to effort `high`, while Claude Opus 5.5, Claude Opus 5.6 and Claude Sonnet 5.6 default to `medium`. An unchanged Messages API request therefore moves from `high` to `medium` when you switch models.

Effort, set through `output_config.effort`, is the control for thinking depth on those three newer models. Thinking is always on there, and both a thinking budget and `{"type": "disabled"}` return a 400. To keep the level that Opus 5 gave you by default, add this to the request body:

```json
"output_config": {"effort": "high"}
```